**I'm scripting our Claude Enterprise cost controls. I assumed the Analytics API would also let me change someone's spend cap. Which call does that?**

The Analytics API is the wrong tool for that step. In Claude Enterprise it reads usage: it returns the same usage and cost data that the analytics dashboard shows, which suits reconciliation and chargeback in your finance tooling. Setting a per-member cap, meaning a ceiling on how much one member can spend, is the job of a separate interface, the Spend Limits API. A script that watches consumption and then adjusts an individual's ceiling therefore needs both: the Analytics API to find out what was used, and the Spend Limits API to set the cap.